**Glossary: five terms on the Claude Sonnet 5.5 spec sheet**

**Active (legacy).** This is the lifecycle status of Claude Sonnet 5.5. The model came out on September 28, 2026, and requests to it are still served. Retirement is committed to happen not sooner than September 28, 2027.

**Adaptive thinking.** In this mode the model chooses how much thinking a request gets. Claude Fable 5.2, Claude Opus 5.6 and Claude Sonnet 5.6 have it always on. Claude Sonnet 5.5 and Claude Haiku 5.5 are adaptive too, without the always-on marking. The term should not be confused with extended thinking, which is the manual `budget_tokens` mode found on earlier models.

**Context window.** Claude Sonnet 5.5 has a window of 1M tokens. Input may be text and images, and output is text. How much prose fits depends on the tokenizer. The current one, which arrived with Claude Opus 4.7, packs roughly 555k words or 2.5M Unicode characters into 1M tokens. Models that predate it fit about 750k words in the same token count.

**Effort.** This parameter governs thinking depth, latency and cost, and it steers adaptive thinking. Each workload should get its own level. With no value sent, the Claude API applies `high` to Claude Sonnet 5.5 and Claude Fable 5.2, and `medium` to Claude Sonnet 5.6, Claude Opus 5.6 and Claude Haiku 5.5.

**Reliable knowledge cutoff.** The term means the date up to which a model's knowledge is most extensive and reliable. June 2026 is the value for Claude Sonnet 5.5, and its training data cutoff falls in the same month.